A conversation that a router or fallback hands from Claude Fable 5.2 to Claude Fable 5.1 loses its earlier reasoning, and no error reports the loss. The cause is that most models are unable to read the thinking blocks that Claude Fable 5.2 generates. If your application moves conversations between models on Claude Platform, the migration to Claude Fable 5.2 therefore includes a step called checking model switches: determine which of your switches keep the reasoning and which drop it.